**End-to-end evaluation in the Claude Cookbook RAG guide**

The end-to-end evaluation in the Claude Cookbook retrieval augmented generation (RAG) guide of July 2, 2024 uses Claude as a judge, Claude 3.5 Sonnet in the recorded run. For every question, the judge compares the pipeline's Generated Answer with a reference Correct Answer and returns its reasoning in an `<explanation>` tag and a true or false verdict in an `<is_correct>` tag. The recorded Basic RAG run over 100 questions lasted about 8 minutes 45 seconds. Running the evaluations in full may hit rate limits, depending on the account's usage tier.